Two engineers on a mobile team each fail to add a server in Claude Code and assume they hit the same wall. Their `claude mcp add` errors differ, and the wording shows which policy list is responsible.

The first sees:

```text
Cannot add MCP server "<name>": server is explicitly blocked by enterprise policy
```

That server is on a denylist, `deniedMcpServers`. A denied server stays blocked even if it also appears on the allowlist.

The second sees:

```text
Cannot add MCP server "<name>": not allowed by enterprise policy
```

Her server simply isn't on the allowlist, `allowedMcpServers`. In both messages `<name>` stands for the server's name. When they write to their administrator, the first is asking about a denylist match, and the second is asking for a matching allowlist entry.